**README for an internal command-line tool targeting Claude Platform on AWS**

This tool wraps a small set of Claude Platform on AWS routes. Each command needs the AWS IAM action shown, written with the `aws-external-anthropic:` prefix in your policy.

| Command | Route | Action |
| --- | --- | --- |
| show usage | `GET /v1/organizations/analytics/usage` | `ListAccountUsage` |
| show cost | `GET /v1/organizations/analytics/cost` | `ListAccountCost` |
| add webhook | `POST /v1/webhooks` | `CreateWebhook` |
| list webhooks | `GET /v1/webhooks` | `ListWebhooks` |
| show webhook | `GET /v1/webhooks/{id}` | `GetWebhook` |
| edit webhook | `POST /v1/webhooks/{id}` | `UpdateWebhook` |
| remove webhook | `DELETE /v1/webhooks/{id}` | `DeleteWebhook` |

**Permissions.** The two analytics commands use separate actions, so a colleague may be able to run one and be refused the other. AWS CloudTrail logs both as Data events.

**Known limits.** The tool has no command for archiving a webhook, since the platform maps no archive route for webhooks as it does for environments, vaults and memory stores.

**Before requesting a new command.** Check that the route has an IAM action mapped to it. The gateway denies every public API route without a mapping. Within the Admin API, four groups of routes are available: workspaces, external keys, telemetry destinations, and the Usage and Cost Analytics API.

**Tasks left to the consoles.** The tool omits workspace and key commands because consoles already handle them. Create, update or archive a workspace in the AWS Console, or in the Claude Console if you have the Admin role. Encryption keys can be registered and attached in the Claude Console.